A per-search charge on top of token costs is a sign that a Claude API request used web search, a server-side tool. Server-side tools can add usage-based fees of this kind. Client-side tools do not, because they are priced the same as any other Claude API request. With either kind, the bill covers the output tokens that the model generates and the total input tokens that it receives, which include the contents of the `tools` parameter. These rules make up tool use pricing.